**Q: If an agent runs `curl` in its shell on self-hosted Claude Managed Agents, what decides which hosts it can hit?**

The sandbox's network access decides it. Shell and file tools are run by a worker, a program that takes work from the server. The worker has whatever network access you allow the container, VM, or other sandbox that it runs in, and every command that an agent runs through the worker has that same access.

The server's fixed list of destinations doesn't apply here, since it covers only the server. To limit what the agent's `curl` command can reach, restrict the network access of the sandbox where the worker runs.